**Every resource on a Claude Managed Agents session has an ID, right? I'm about to collect them all into an array with the Ruby SDK.**

Not every one: a memory store entry has no `id`. The call `client.beta.sessions.resources.list(session.id)` returns the resources attached to the session in `.data`, and any code that reads IDs from that list should skip memory stores:

```ruby
listed = client.beta.sessions.resources.list(session.id)

ids = []
listed.data.each do |entry|
  ids << entry.id unless entry.type == :memory_store
end
```

Write the comparison against the Symbol `:memory_store`. The Ruby SDK exposes the entry's `type` as a Symbol, and in Ruby a Symbol never equals a String, so a check against `"memory_store"` would fail to match and the memory store entry would reach the `entry.id` call.